**Which scopes Set Spend Limit allows per organization type**

`POST /v1/organizations/spend_limits`, the Claude API's beta Set Spend Limit method, ties the allowed scope to the kind of organization making the call. A Claude Enterprise organization sets `user` limits, each covering one member. A Claude Console organization sets `organization` and `workspace` limits, and setting those two through the API is in an early access preview that is requested from the Anthropic account team. Every other pairing of organization type and scope returns HTTP 400.